# Minimizing or closing the iOS Simulator pane

The iOS Simulator pane in Claude Code Desktop (public beta, macOS) can be minimized or closed, and Claude can still use the simulated device either way. Minimizing keeps the device in view at a small size. Closing the pane, whether full-size or minimized, leaves the device attached and running unless it goes unused long enough to shut down. To see the device again, reopen the pane.